**Which settings can't I manage in the Enterprise Admin Console?**

*Moving our Claude Desktop 3P config into the console, and I can't find `deploymentLogo` or the option that disables claude.ai sign-in. Are they hidden somewhere?*

They aren't there. The Enterprise Admin Console leaves out bootstrap keys, along with settings that only make sense on the device itself; disabling claude.ai sign-in is one of those.

Four more keys can't be held in the console:

* `modelCatalogEnabled`
* `modelCatalogUrl`
* `deploymentDisplaySubtitle`
* `deploymentLogo`

If your existing MDM profile or bootstrap server configuration relies on any of these, account for that when you plan the migration, since the console has no place to store them.